**When chats and coding sessions from commercial products may be trained on**

Chats and coding sessions from Anthropic's commercial products (Claude for Work, the Anthropic API, Claude Gov and others) become eligible for model training through the user's own action. Training on inputs and outputs is off by default, and two kinds of action change that: choosing to let Anthropic use the data, or explicitly reporting feedback or bugs. A concrete case of the second kind is rating a conversation with the thumbs up/down feedback button.